**Connector status went back to "Test link only"**

*Q: Requested review for the Continue with Claude dialog box. Changed my OAuth app. Connector now says "Test link only". Why?*

That fits a canceled request. In sign-up from your connector (the beta feature behind Claude's **Continue with Claude** dialog box), a change to the OAuth app that starts an app review also cancels any open connector review request. The connectors in that request then go back to one of two statuses in the Claude Console: **Test link only** or **Not approved**. Seeing **Not approved** after such a change can therefore come from the same cancellation. Wait for the app's review to end, then request the connector review again.